**What is Graphify in the Claude Marketplace, and what would I use it for?**

Graphify is a plugin that links Claude to your own Graphify workspace, where your repositories have been indexed as a graph of code relationships. Once it is connected, you can stay inside Claude while you explore how a codebase is structured, trace the dependencies between its parts, judge what a proposed change is likely to affect, and recall knowledge that has been saved about the repository. You need a Graphify account and access to an indexed workspace first, since the plugin answers from that index. Its listing sums up the purpose this way: "Explore your codebase's structure, trace dependencies, assess change impact, and recall repository knowledge from Graphify inside Claude."